Devendra supports the Windows desktops at an architecture firm. A designer files a ticket: Claude Code won't even open an HTML page on the office file server in order to publish it as an artifact, although she can open that page herself. Devendra suspects a permissions bug.

The refusal is deliberate. When an artifact's file sits at a path that names a network host, merely looking up the path makes contact with that host. On Windows, the contact can hand the host the user's credentials. For that reason Claude Code neither reads the file nor publishes it, and reports `Not published: that file is on a network share`. The rule covers Windows `\\server\share` paths outside a mapped drive passed at launch with `--add-dir`, and macOS or Linux automount paths like `/net/<host>/page.html`. Devendra tells the designer to copy the page to a local disk and ask Claude again.